**Q: If my server throws a 500 when a Zoom webhook arrives, Zoom will try again a few times, won't it?**

It will, according to the webhooks subscriptions reference in the Zoom plugin (`partner-built/zoom-plugin` in Anthropic's knowledge-work-plugins repository). That reference says Zoom retries failed webhooks up to 3 times, and it identifies failed webhooks as those that get 5xx responses. A 500 falls in that range, so it qualifies. The retries are capped at 3, and the statement covers 5xx responses specifically. The reference's Express example answers a successfully handled event with `res.status(200).send('OK')`.